**Q: The startups in Anthropic's Claude Tag guide all put Claude in pretty much every Slack channel, right?**

No, they varied. According to "The Claude Tag guide for startups" (November 13, 2026), some of the companies had added Claude to nearly every channel, while others had focused deeply on one or two specific use cases. The eight featured startups were Kikoff, NavigateAI, Campfire, Flagler Health, Moritz, Orderful, Valence and Descript. The guide compared how they used Claude Tag, the product that adds @Claude to Slack channels, across five use cases: on call, thread to PR, company brain, self-serve data and routine reporting.